Ngozi, a freelance automation developer, has a remote-desktop library that can grab the screen and send keystrokes. She expects to write a big dispatcher that reads raw JSON from Claude and guesses what each field means.

A driver for the beta computer toolset in the Anthropic Python SDK needs no such dispatcher. In a `BetaAbstractComputerToolset20260801` subclass, each desktop tool is a method that takes a `BetaToolsetCallContext` and an `input`. That `input` arrives already parsed as a `BetaComputer<Tool>Input` from `anthropic.types.beta`, and its docstring is the tool's contract, so that is where Ngozi reads what the fields mean. In this excerpt, `self.backend` is her library.

```py
from anthropic.tools.computer import BetaAbstractComputerToolset20260801, BetaScreenshotResult, BetaToolsetCallContext
from anthropic.types.beta import BetaComputerScreenshotInput

class MyDesktop(BetaAbstractComputerToolset20260801):
    def screenshot(self, context: BetaToolsetCallContext, input: BetaComputerScreenshotInput) -> BetaScreenshotResult:
        return BetaScreenshotResult(data=self.backend.png_base64())
```